**Q: When my Claude Agent SDK callback answers an `AskUserQuestion` call, I can send back just the user's picks, can't I? Claude wrote the questions, so repeating them seems redundant.**

You need both pieces. The updated input returned from `canUseTool` must include `questions`, the original array passed straight through, because tool processing requires it. Next to it goes `answers`, an object in which each key is a question's `question` text and each value is the `label` of the selected option.

In TypeScript:

```typescript
return {
  behavior: "allow",
  updatedInput: {
    questions: input.questions,
    answers: {
      "How should I format the output?": "Summary"
    }
  }
};
```

The key is the full question text, not the short `header`. Python uses the same two keys inside `PermissionResultAllow(updated_input=...)`.